A team that runs a customer-facing chatbot on the Claude API may want its trial runs kept away from the traffic that customers generate. It can give live requests a Production workspace with full rate limits and monitoring, rehearse releases in a Staging workspace whose limits resemble production, and leave experiments to a Development workspace with lower rate limits. On Claude Platform, this use of workspaces is known as environment separation.